# Timeline of a Case Handoff in the legal-clinic Plugin

The `legal-clinic` plugin (Claude for Law School Clinics), published in Anthropic's claude-for-legal GitHub repository, moves active cases from one student cohort to the next with handoff memos, one written for each case. The sequence below follows those memos through a change of semester.

**About 1–2 weeks before the semester ends.** Someone runs `/legal-clinic:semester-handoff`. That person is the professor, although departing students can also run the command on their own cases.

**When the command finishes.** It outputs per-case memos plus a summary. These belong in a semester folder inside `handoffs/`, named by year and term in the form `[year]-[spring|summer|fall]`. A handoff at the close of the spring 2026 semester would go in `2026-spring`; other examples are `2026-summer` and `2026-fall`.

**At the start of the next semester.** The incoming cohort runs `/legal-clinic:ramp`. Each new student is shown the handoff memos for the cases assigned to them and reads those memos during `/ramp`.

**After the transition.** The memos stay on disk. A folder such as `2026-spring` remains in place when later folders such as `2026-fall` are added. Historical handoffs are kept because they are useful in two ways: the clinic has its own record of how cases transitioned, and students can trace how a case developed over several semesters.

The two commands in order:

```
/legal-clinic:semester-handoff
/legal-clinic:ramp
```